The `--api-url` flag gives `setup init` the base URL of the Claude API. `setup init` belongs to the setup component for MCP tunnels, a Claude Platform feature in research preview. This flag has no default and is marked required, but the command line is not the only place to provide it: the same value is also read from the `API_URL` environment variable.

```bash
docker compose run --rm setup init --api-url="$API_URL" --output=dir:/path
```